# Version checklist for tool output fields in the TypeScript Agent SDK

Several fields in the TypeScript Agent SDK's tool output types depend on a version. The SDK version tracks the Claude Code version it bundles, so a feature that needs a given Claude Code version needs the SDK release with the same patch number or later. SDK v0.3.191, for instance, bundles Claude Code v2.1.191.

| Requirement | `BashOutput` item | What it reports |
| - | - | - |
| Claude Code v2.1.210 | `backgroundCwdHint` | A backgrounded command contained a directory-change builtin such as `cd`, `pushd`, `popd` or `chdir`, and the session working directory didn't change |
| Claude Code v2.1.227 | `backgroundEndsWithFinalResponse` | A subagent running in the foreground owns the backgrounded command, which ends when that subagent's run ends |
| Agent SDK v0.3.227 | `gitOperation.commit.branch` | The branch named in git's commit summary line |
| Agent SDK v0.3.234 | `reopened` in `gitOperation.pr.action` | A `gh pr reopen` command |

Each row applies to the listed version or later. `BashOutput` is the result type of the `Bash` tool.

A missing field doesn't prove that the version is too old. Claude Code omits `backgroundEndsWithFinalResponse` when the command survives the turn, which is the case for commands started by the main conversation or by background subagents. It omits `gitOperation.commit.branch` for a commit made on a detached HEAD.

One version takes something away. Agent SDK v0.3.317 removed `"file_unchanged"` from `FileReadOutput`, the result type of the `Read` tool, and any code that tests for that value no longer compiles. Delete the test if all your Read results come from Claude Code v2.1.317 or later. If any come from an earlier version, including results you saved, declare the removed type in your own code and cast the Read call's `tool_use_result`.